At a travel agency, one login system hands out access tokens for the booking service, the billing service and a new MCP server. The developer, Ifeoma, worries that a perfectly valid token meant for billing could also open her MCP server. The `expectedResource` option of `requireBearerAuth`, the Express token check in v2 of the MCP TypeScript SDK, handles this case. It accepts only tokens issued for this server, so a token meant for another service is refused. The option is compared with the `resource` field of the `AuthInfo` that her token verifier returns:

```typescript
const serverUrl = new URL("https://mcp.example.com/mcp");

// In the object returned by verifyAccessToken:
//   resource: new URL(claims.aud)

const requireAuth = requireBearerAuth({
  verifier,
  requiredScopes: ["mcp"],
  expectedResource: serverUrl
});
```

Her verifier fills `resource` from the token's audience claim, and she sets `serverUrl` to her own server's address.